**Which events can I still send once a Claude Managed Agents session has used up its budget? I have a custom tool result waiting to go back.**

Send it. At the cap, the session accepts settle events, which resolve work already in progress instead of starting something new. There are four:

- `user.tool_confirmation`
- `user.tool_result`
- `user.custom_tool_result`
- `user.interrupt`

Anything that starts new work, `user.message` for instance, gets a 400 that names this list. Being accepted is different from resuming, though. Your `user.custom_tool_result` settles the pending call, but no event of any type restarts a session paused at its budget. Only changing the cap or removing the budget does that.